Vault IDs in Claude Managed Agents are references to MCP credentials. They belong to the session, which is the stateful interaction with an agent at `/v1/sessions`. There they sit beside two other parts of the session: its resources, meaning the files, repos and memory stores attached at startup, and its conversation, the stream of events flowing in and out.